**Q: We run models through Amazon Bedrock. I've heard that third-party providers only work in the Claude Code CLI. Does that rule out the IDE extensions and Desktop for us?**

It doesn't. Claude Code supports third-party providers in three places: the CLI, VS Code, and JetBrains. The JetBrains integration runs the CLI in your IDE's terminal.

Desktop follows different routes. It can connect through an LLM gateway. If what you want is Desktop's Code tab running on a supported cloud provider, for example Amazon Bedrock or Claude Platform on AWS, the product to use is Claude Desktop on 3P. For a Bedrock setup like yours, that is the route for anyone who wants the Code tab.